**Troubleshooting a measured latency search on a Claude workload**

A measured latency search compares many speed changes, called levers, to a Claude API workload using an eval. Each entry below describes a way it goes wrong and the correction.

**The project has no eval for this workload.** The search depends on an eval covering the workload, an interest in comparing many changes, and a measuring budget that is approved or nearly so. Lacking any one of these, switch to trying one change at a time.

**The estimate is enormous because every lever is crossed with every other.** That design is unaffordable on any real eval. Work through one workload at a time, in stages.

**The current setup was left out of a comparison.** A pass runs several configurations (combinations of model, effort and thinking) interleaved on identical tasks, and the baseline always belongs in it. Only a pass over the whole eval, minus any set-aside tasks, counts as a full pass.

**A lever was dropped because a cached table marked it unavailable.** Check the lever's live documentation page before excluding it. The eval has no chance to correct a skip, unlike any other decision in the search.

**Nobody can say which change produced the gain.** Remove each kept change once, and the result shows its share.

**The report quotes numbers from the passes used to choose the winners.** Run the two chosen results again in a fresh pass and report those figures. The workload's owner decides afterwards.